**Q: I edited my mod's `prompt.attachment` hook, but when I resume an old Claude Code session the attachments still have the earlier rewrite. Shouldn't the hook be asked again on resume?**

Not since Claude Code 2.1.333 (November 30, 2026). A `prompt.attachment` hook can rewrite an attachment or leave it out, and that release changed resumes to reuse the hook's earlier rewrite or leave-out without asking again.

Two exceptions end the reuse. The first is a new mod that hooks the attachment. The second is an explicit call from a mod:

```
$.ui.invalidate('prompt.attachment')
```

In your case, making that call is the way to stop the resumed session from reusing the earlier result.